# Decision Guide: MCP App or Standalone Web App?

An MCP App is an interactive HTML interface that a Model Context Protocol (MCP) server returns and that the host, the chat application, renders inside the conversation. The alternative is a standalone web app shared by link. Four questions separate the two.

**Does the interface belong with the discussion?** An MCP App sits alongside the messages that led to it. Nobody switches tabs, loses their place or wonders which chat thread held the dashboard.

**Does data need to move both ways?** The app can call any tool on the MCP server, and the host can push fresh results to it, all through existing MCP patterns. A separate web app would need its own API, authentication and state management.

**Should the interface trigger actions in services the user already connected?** An MCP App can delegate an action to the host. It requests an outcome such as "schedule this meeting", and the host routes the request through the user's connected capabilities and tools, subject to user consent. The app avoids implementing and maintaining direct integrations, for example with email providers.

**Must a host be able to display the interface without fully trusting its author?** MCP Apps run in a sandboxed iframe under the host's control. They can't reach the parent page, steal cookies or escape their container, so hosts can safely render third-party apps.

| Situation | Choice |
|---|---|
| The use case benefits from none of these four properties | A regular web app might be simpler |
| Tight integration with the LLM-based conversation is wanted | An MCP App is a much better tool |